Code that parses a successful service account lookup in the Claude API meets several groups of fields in the example 200 response. Descriptive fields are `id`, `name`, `description`, `organization_role` and `type`. Three timestamp and actor pairs follow: `created_at` with `created_by_actor_id`, `updated_at` with `updated_by_actor_id`, and `archived_at` with `archived_by_actor_id`. Together they form a `ServiceAccount` object, the return value of the Get Service Account endpoint, which retrieves a named non-human identity and takes an `org:admin` OAuth access token instead of an Admin API key.